An IT administrator named Fatima has watched her team learn to ignore automated messages. A daily "all clear" lands in the channel so often that people skip it, including on the day it says something different.

When she sets up a daily check in Claude Tag, she can avoid that pattern. Such a check is a routine, meaning recurring work that Claude runs on a schedule and posts in the channel. The setup message can say what to do when there is nothing to report, so Fatima ends hers with this line:

```
If nothing needs attention, post nothing.
```

On a quiet day the routine now stays silent. As a result, any post from it means there is something to look at.